An admin who wants to cap what Claude spends in Slack has three levels to work with in Claude Tag: one limit for the whole organization, a default limit for channels, and a specific limit per channel. None of these controls appears in Claude Tag admin settings. They sit on their own page, which also reports how much each channel has spent against its limit. That page is the usage page, `claude.ai/admin-settings/usage/claude-tag`, and it is unavailable when the organization's billing goes through a reseller.